A São Paulo team building a bus-arrival app passes dates like `08/09/2025` from its reporting form to the Claude Code usage pull. The lead also wonders why late-evening sessions seem to be counted a day later than the local calendar says.

Both issues come down to how the Claude Code Analytics API treats dates. Everything is in UTC. The required `starting_at` parameter is written as YYYY-MM-DD, represents midnight UTC of that day, and returns metrics for that single day. São Paulo's late evening already falls on the next UTC date.

Build the value from the UTC clock, as in this Python snippet:

```python
from datetime import datetime, timedelta, timezone

day = datetime.now(timezone.utc).date() - timedelta(days=1)
starting_at = day.strftime("%Y-%m-%d")
```

Returned records carry a UTC timestamp such as `"date": "2025-09-08T00:00:00Z"`, so label the report's days as UTC.